SSH settings deployed to Claude Desktop through a managed profile, a registry policy, or the profile's bootstrap server can stop taking effect after a user signs in to an organization and chooses it. If that organization uses the Enterprise Admin Console, the device has moved to the console's configuration. The profile's `sshHostAllowlist`, `sshConfigs`, `disableDesktopLocalSessions`, `sshTransport`, `sshClientPath`, and `sshHostSandboxUnavailable` no longer apply, and leaving a key unset in the console doesn't bring the profile's value back. Where the move is permitted, repeat the needed SSH settings in the Enterprise Admin Console.